# Troubleshooting: a symlinked skill is missing from an installed Claude Code plugin

**Symptom.** A plugin's `skills/` directory contains a symbolic link, but the skill is absent after the plugin is installed in Claude Code.

**Background.** Symlinks inside a plugin directory are the way to share files with other parts of the same marketplace (the `marketplace.json` catalog and the plugins hosted with it). Claude Code decides what to do with each link at the moment it copies the plugin into its cache.

**Check 1: where does the target resolve?** A link that leads out of the marketplace is dropped for security. Move the shared content into the marketplace. A target elsewhere in the marketplace gets dereferenced, meaning its content is copied where the link stood. A target in the plugin's own directory keeps its link, stored as a relative symlink.

**Check 2: how was the plugin installed?** Installing from a local path changes the outcome. So does a `command` source left at its default `mode` of `copy`. In both cases Claude Code keeps links internal to the plugin and skips the rest, so a link to a sibling plugin's skill disappears even though it is inside the marketplace.

**Check 3: was the link created properly?** For a meta-plugin that borrows the skill `foo` from a sibling named `shared-plugin`, run this inside the meta-plugin:

```bash
ln -s ../../shared-plugin/skills/foo ./skills/foo
```

Outside the two install types in check 2, the cached plugin then holds a copy of `foo`'s content. The Windows route is `mklink /D` from an elevated Command Prompt; enabling Developer Mode is the alternative.